`apt`, `cargo`, `gem`, `go`, `npm` and `pip` are the keys accepted by `packages`, the field that preinstalls software in a Claude Managed Agents (beta) cloud environment. The managers run in that alphabetical order, and versions can be pinned.

| Field | Package manager | Example |
| --- | --- | --- |
| `apt` | System packages (apt-get) | `"graphviz"` |
| `cargo` | Rust | `"hyperfine@1.18.0"` |
| `gem` | Ruby | `"rails:7.1.0"` |
| `go` | Go modules | `"golang.org/x/tools/cmd/goimports@latest"` |
| `npm` | Node.js | `"express@4.18.0"` |
| `pip` | Python | `"sqlalchemy==2.0.30"` |